**Need a formula: how large must a score gap between two Claude API configurations be before it stands out from run-to-run noise?**

The yardstick is the eval's noise floor. Compute it from the baseline run at the rep count you actually used, where a rep is one repeated run of a case. It is the half-width of the paired-difference 95% confidence interval on the target metric at the current n × R, with n cases and R reps. When the metric is a pass-rate, a rough version is:

```
noise floor ≈ 1/sqrt(n·R)
```

That shortcut is for pass-rates, so for another metric, work out the interval's half-width from the baseline results.